**Q: Claude Desktop, Google Cloud's Agent Platform, base URL on a Private Service Connect name. How do I switch off tool search?**

Set `toolSearchEnabled` to `false`. When the base URL in Claude Desktop on 3P (third-party deployments) is at Google's or Amazon's own host, that setting turns off MCP tool search, the on-demand loading of MCP tool schemas, along with Claude Code's experimental beta features. The provider's Auto mode review is the exception and isn't turned off by it.

A Private Service Connect name counts as Google's host, and a VPC endpoint counts as Amazon's host for Amazon Bedrock and Amazon Bedrock Mantle. Before Claude Desktop 19.56994.0, tool search and the beta features are already off by default with these URLs.